**Q: How do I see every matter I've set up in the litigation-legal plugin, and which one I'm in?**

Run `/litigation-legal:matter-workspace list`. This subcommand of the `matter-workspace` skill in Anthropic's claude-for-legal repository enumerates `matters/*/matter.md` and pulls each matter's status from the file's front-matter or its first few lines. The result is a table with these columns:

| Slug | Client | Matter type | Status | Opened | Active |
|---|---|---|---|---|---|

The slug is the matter's short folder name. An asterisk, `*`, marks the matter that is currently active. Closed matters, which live in `_archived/*`, appear under a separate "Archived" heading when any exist.